# Decision guide: is your stack ready for MCP Enterprise-Managed Authorization?

The Enterprise-Managed Authorization extension lets an organization govern access to Model Context Protocol (MCP) servers from its identity provider (IdP). Five questions decide whether a rollout can proceed.

**Does the MCP client support it?** Support varies by client. Like every MCP extension, this one is opt-in and is never on by default. Plan for work from the IT team too, since client-level support from IT is typically required in addition to the client application.

**Can administrators point the client at the IdP?** A supporting client must let administrators configure the enterprise IdP's endpoints. That configuration typically sits in organization-level settings, not in each user's own settings.

**Which products fill the two token roles?** Apart from the client, the flow needs an enterprise IdP that issues the ID-JAG (Identity Assertion JWT Authorization Grant) and an authorization server that accepts it and hands back an access token. Two separate products can cover these roles, or a single product can do both.

**Which draft revision does each product follow?** The IETF OAuth working group specifies ID-JAG in draft-ietf-oauth-identity-assertion-authz-grant, and implementations track different revisions of it. Read each vendor's documentation to learn the revision it targets.

**What does the MCP server itself need?** Its requirement is to use an authorization server that accepts ID-JAGs. Integration with IdP admin APIs is optional. A server that takes this extra step publishes its resource descriptor, which lets enterprise administrators set access policies for it in their IdP admin console.